Do additional, unrecited elements defeat infringement of a patent claim? The answer is affected by whether the claim's wording is closed, semi-open or open. "Consisting of" is the closed form, "consisting essentially of" the semi-open form, and "comprising" the open form. Anthropic's claude-for-legal repository gives this classification in its `/claim-chart` skill, which tells Claude to account for the transitional phrase when it parses asserted claims.